**Which organizations can upload bundles by script**

Tomás freelances for two clients. At a logistics firm on Claude Enterprise, he wrote a script that uploads a package of skills and commands for the staff. A small startup that works in Claude Console now asks him to set up the same script for them.

The script relies on the Claude Plugins API, specifically Create Plugin (`POST /v1/organizations/plugins`), and it will not carry over. The Plugins API is available to Claude Enterprise organizations only. Claude Platform (Claude Console) organizations, like the startup, cannot use it.

A second exclusion applies as well: organizations with HIPAA readiness enabled do not have the Plugins API. Before quoting this kind of work, Tomás checks two things about a client: that the organization is on Claude Enterprise, and that HIPAA readiness is not enabled.